**What is `CallWithBearerToken` in Claude Platform on AWS, and can I scope it to one workspace?**

`aws-external-anthropic:CallWithBearerToken` is the extra IAM action needed by a principal that authenticates with an API key instead of SigV4. It sits at the authentication layer and has no API route of its own. It also doesn't bind to a workspace ARN, so it goes in an Allow statement with `"Resource": "*"`, such as the one that holds `ListWorkspaces`:

```json
{
  "Effect": "Allow",
  "Action": [
    "aws-external-anthropic:ListWorkspaces",
    "aws-external-anthropic:CallWithBearerToken",
    "sts:TagGetWebIdentityToken"
  ],
  "Resource": "*"
}
```

This grant comes on top of the principal's other permissions. It still needs the actions for the calls it makes, such as `aws-external-anthropic:CreateInference`, plus `sts:GetWebIdentityToken`.